**Exposing a local eval script to a Claude Managed Agents agent**

Suppose an eval script runs on your own machine with its own authentication, and an agent should be able to trigger it. A custom tool handled on the host does this. The same arrangement serves third-party APIs, the `gh` CLI and anything else that needs host-side auth or binaries. The steps use the TypeScript SDK.

**1. Declare the tool on the agent template.** Give it a name and an input schema, and put no credentials in it.

```ts
tools: [{ type: 'custom', name: 'run_eval', input_schema: { /* suite */ } }]
```

**2. Handle the call in the orchestrator.** The orchestrator is the process reading the session's SSE stream. It matches on the event type, the tool name and the permission. `runEval` below is your own function, using the host's credentials.

```ts
for await (const event of stream) {
  if (event.type === 'agent.custom_tool_use' && event.name === 'run_eval' && event.evaluated_permission === 'allow') {
    const result = await runEval(event.input.suite)
    await client.beta.sessions.events.send(session.id, {
      events: [{
        type: 'user.custom_tool_result',
        custom_tool_use_id: event.id,
        content: [{ type: 'text', text: JSON.stringify(result) }],
      }],
    })
  }
}
```

This branch covers `allow` only. Events whose `evaluated_permission` is `ask` or `deny` are handled differently and do not belong in it.

**3. Skip the web server.** No public endpoint is involved. The request arrives on the stream that the orchestrator already holds open with your Anthropic API key, and the result returns through `events.send()` under that same key. The orchestrator acts as a client, so nothing unauthenticated is listening on the machine.